RED is the "stop, talk to legal first" result of the nda-review skill in Anthropic's commercial-legal plugin (claude-for-legal repository). An NDA is RED when it hits a position on the team playbook's "never accept" list, or when the agreement's structure is incompatible with the team's standard posture. The skill offers three examples: a one-way NDA where the playbook requires mutual, a perpetual term where the playbook caps at a finite period, and governing law that appears on the "never" list.